# Reference card: who can unblock a Claude Tag apply

Some Terraform applies against Claude Tag fail because of how the channel or organization is set up. This card sorts four such conditions by the fix. It applies to Anthropic's Terraform provider and the Claude Tag API, which is in beta for Claude Enterprise organizations only.

| Condition | Symptom | Fix |
| --- | --- | --- |
| Claude is on in the Slack channel | Removal is refused with `slack_channel_enabled` | Apply `enabled = false`, then remove the channel |
| The channel has a setting that stops API removal | Removal returns a `400` with no code | Stop managing the channel and ask an organization owner to remove it in claude.ai |
| An owner moved the channel or workspace onto a restricted runner pool | Each apply fails | Name the pool in `environment_id` |
| A restricted compliance configuration is in force | Setup, Bundle attachment and setting changes are refused | Removal still works; leave `enabled` alone |

**First row.** A channel can inherit `enabled`, so its stored value may not tell you whether Claude is on. Read `settings.enabled` from the `anthropic_beta_claude_tag_slack_channel` data source with `include_inherited = true`, which returns the settings that apply after inheritance.

**Second row.** Turning Claude off makes no difference to the codeless `400`.

**Third row.** The failures continue until the configuration names the pool.

**Fourth row.** Zero data retention is one such configuration. Under it, the API rejects requests that set up a channel, attach a Bundle or change a setting, and `enabled` is a setting. The API removes the channel even while Claude is on, so the first row's preparatory step doesn't belong here.